`deletion_protection`, when it is on for a resource of the Anthropic Terraform provider, makes the plan fail in three cases:

1. `terraform destroy` would destroy the resource.
2. A deleted resource block would destroy it.
3. A change to the configuration would replace it.

If the plan fails because a protected resource would be destroyed, nothing is destroyed. Replacements that Terraform forces through `-replace`, `replace_triggered_by`, or a tainted resource are different: the apply fails even if the plan ran without errors.